An infrastructure lead suspects that an old traffic-inspection appliance rejects connections from the newly updated proxy for her Claude Code sessions. Certificates and credentials check out, and she wants to test the theory without rolling the update back.

The self-hosted Agent Proxy can switch entirely to the TLS key exchange of its earlier releases. She sets this environment variable on each copy of the proxy:

```
SELF_HOSTED_AGENT_PROXY_DISABLE_STRONG_TLS=true
```

Then she restarts the proxy and repeats the request that failed. The change applies to the whole proxy, and it's meant to come off again. If the request still fails, she removes the variable and restarts the proxy. If it succeeds, she removes the variable and restarts once the program, server, or device accepts the default key exchange.